# Zero data retention for end customers on Claude Platform

A company that builds a product on Claude has customers of its own, called end customers. Some of these companies can offer their end customers zero data retention (ZDR) on certain models. The offer is relevant when the company runs end-customer requests on Claude models that require data retention.

In a promptable offering, meaning a product whose users can direct or prompt the model, the company has two duties: it must accept Anthropic's terms, and it must check which end customers are eligible. When users can't direct or prompt the model, the company should start by checking whether it needs the terms at all.

## Who can receive it

On the models that the terms cover, only eligible business customers can be offered ZDR. Some end customers don't qualify, and creating a user profile for a customer doesn't change that. An end customer that serves Claude onward to its own customers can get ZDR for its internal use only.

## What it applies to

| Platform | Scope of ZDR |
| --- | --- |
| Claude Platform | A workspace |
| Claude Platform on AWS | A workspace |
| Claude Models on Google Cloud (Anthropic managed) | A workspace |
| Amazon Bedrock | A whole AWS account, set up account by account |
| Claude Models on Google Cloud (Google managed) | Can cover a whole project |
| Microsoft Foundry | Can cover a whole subscription |

## When setup is due

All setup steps must be finished before an end customer is offered ZDR on these models. The exception is a model for which Anthropic has given the company a later date. The steps for that model are then due by that date, although the terms might have to be accepted sooner.